**Does Anthropic scan the image I use for a self-hosted sandbox?**

*I'm new to Claude Managed Agents and just built a sandbox image for our own infrastructure. Suppose one of the packages in it turns out to be malicious. Would Anthropic catch it?*

No. With self-hosted sandboxes in Claude Managed Agents (beta), Anthropic cannot verify your worker build, because it inspects neither the sandbox image nor the runtime. A supply-chain compromise, such as the malicious package you describe, can't be detected from Anthropic's side. Image quality and runtime hardening belong to you. Recommended practices include dropping Linux capabilities you don't need, running as a non-root user, and making the root filesystem read-only. Limiting outbound traffic to the endpoints your tools require also matters, since a compromised tool execution can otherwise reach arbitrary external hosts.